**The diagnosis value `pattern=first_message_rewritten`**

`pattern=first_message_rewritten` identifies an edit to the first user message of a conversation. It is expected in the diagnosis header, the response header that names the shape of a history edit, when the self-test of the Python script `drop_block_probe.py` alters that message and replays a `thinking` block after it. The expectation applies on the Claude API and to models with preserved thinking, such as Claude Opus 5.5, whose thinking blocks must match the conversation that produced them.